# Questions and answers: how corrections persist in Claude Code

**Does Claude Code keep anything between sessions without my writing it down?**
Yes, through auto-memory. This feature automatically saves preferences, corrections and patterns from one session to the next.

**Which command controls it?**
Run `/memory`, which configures the built-in memory system in Claude Code.

**Where do the saved memories go?**
Auto-memory writes to `~/.claude/projects/<project>/memory/`. There is one directory per git repo root, so two repositories have two separate directories.

**I opened `CLAUDE.md` and found none of those memories. Is something broken?**
No. Auto-memory is separate from the `CLAUDE.md` instruction files. Both the user-level `~/.claude/CLAUDE.md` and the project-level `./CLAUDE.md` are files that you maintain by hand, and auto-memory uses its own directory.

**Can a reviewer on GitHub get a correction into `CLAUDE.md`?**
Yes, after one setup step. Run `/install-github-app` in Claude Code to install the GitHub Action. From then on, tagging `@claude` in a pull request comment adds a learning to `CLAUDE.md` during the review, as in:

```
@claude add to CLAUDE.md to never use enums, always prefer literal unions
```

**What does "Compounding Engineering" mean?**
It is the name for this habit of recording review corrections as rules. The effect compounds because each correction makes all later sessions better.

**Which route fits a rule that the whole team should share?**
Use the project's `CLAUDE.md`. The Claude Code team keeps that file at the repo root and checks it into git, and the `@claude` tag lets reviewers add to it from a PR comment.